A dream's input memory store stays untouched in Claude Managed Agents. The dream, a job in which Claude reorganizes an agent's memory using past session transcripts, puts its results in a second store called the output memory store. Because the two stores are distinct, a developer can look through what the dream produced and throw it away if the result disappoints. This holds for Dreams as offered in research preview on the Claude API.